**Q: Quick way to check a regex before it goes into a hookify rule?**

Run it through Python from the command line. Patterns in the hookify plugin (anthropics/claude-plugins-official) use Python regex syntax, and the plugin's writing-hookify-rules skill says to test a pattern before using it in a rule. The skill gives this one-liner:

```bash
python3 -c "import re; print(re.search(r'your_pattern', 'test text'))"
```

Replace `your_pattern` with the regex you plan to use and `test text` with a sample of the command or code you want the rule to catch. The skill's alternative is an online regex tester such as regex101.com, set to the Python flavor.